**I assumed that Claude would only see what my own Bitsight login can see. Is that how the plugin handles permissions?**

That matches what Bitsight's listing in the Claude marketplace says. The Bitsight MCP server, which connects Claude to Bitsight, uses your own identity. It respects three kinds of limits on your account: role-based access controls (permissions tied to your role), access groups, and subscriptions. The result, according to the listing, is that the server never reaches data you aren't already entitled to see. If your Bitsight account has no entitlement to certain data, asking for it through Claude doesn't open it up.